An IT administrator keeps a short inventory of what each connected app lets Claude do. The legal team has asked to link its Ironclad account, and before adding an entry he wants the exact list of operations involved.

Ironclad Contracts, the Claude marketplace plugin built on Ironclad's MCP server, provides six tools:

- `conversational_search`
- `create_obligation`
- `get_obligation`
- `list_obligations`
- `list_obligation_types`
- `update_obligation`

Only `conversational_search` has no mention of obligations in its name; the plugin's search covers the contract repository and workflows in plain language. The other five concern contractual obligations, which the plugin can create, read, list and update on Ironclad records. For his notes, the administrator can add that the Obligation Management tools need Ironclad's Obligations add-on and follow the product's repository-record permissions.